Pro and Max subscribers saw Claude chat and Claude Cowork merge in September, with "Max" here covering the plans now called Max and Ultra. Claude Enterprise plans followed on October 23, 2026, when Anthropic made the same combination generally available to them. The merged product, in which chat and Cowork work as a single Claude, is called the unified Claude experience.